**How long does a Code Review run take?**

Anthropic's figure at general availability, announced October 15, 2026, was 6-10 minutes for most reviews by Code Review, the Claude Code feature that checks pull requests. During the research preview, reviews took about 20 minutes, and Anthropic describes the change as roughly 3x faster. The claim covers most reviews, so it is not a promise for every pull request. Faster reviews were among the things that preview teams had asked for, according to Anthropic.